**`response.content` and the branch that follows it**

`response.content` is appended to the history as an assistant message as soon as a subagent's reply arrives in Anthropic's Python orchestration mode example for the Claude API. Only afterward does the loop look at `stop_reason`. A `pause_turn` triggers another request, `tool_use` leads to running tools, and anything else returns the text blocks joined together. For `max_tokens`, a truncation warning is added to the end of that text.

```python
messages.append({"role": "assistant", "content": response.content})
if response.stop_reason == "pause_turn":
    continue
if response.stop_reason != "tool_use":
    text = "".join(
        block.text for block in response.content if block.type == "text"
    )
    if response.stop_reason == "max_tokens":
        text += "\n\n(warning: subagent response was truncated at max_tokens)"
    return text
```